A craft brewery's lone developer queues changes to Claude's Slack setup, and any failed job goes back on the queue a minute later, whatever went wrong. The Claude Tag API, a beta for Claude Enterprise organizations, calls for a different reaction to each status.

For `429`, the job waits the number of seconds in the `retry-after` header and then resends. For `409` with no error code, it reads the resource again and resends only if the change is still needed. For `500` or `503`, it resends the unchanged request with exponential backoff and a cap on attempts.

That last rule has exceptions: requests that create a Claude Tag Bundle, and requests for a Bundle's repositories or plugins. After a `503` on repositories or plugins, the job first reads the list to see what was stored, and retries with backoff only if the change is still needed.